**If a session hits its budget mid-run and I then raise the budget, what will the event stream show for the workflow run?**

You'll see a pause followed by a fresh running event. In Claude Managed Agents (beta), a session budget caps spend, dynamic workflow runs included, and it can only be set when the session is created. On reaching it, runs pause, and each paused run reports `workflow_run.status_idle`. Raising or removing the budget resumes the runs that it paused, and each resume after a budget pause sends `workflow_run.status_running` again with the same `workflow_run_id`.

One run can therefore send `workflow_run.status_running` several times, so don't count those events as new runs. When you raise the amount, remember that it is in cents: a `max_list_cost.amount` of `"25000"` is $250.00.